# The 29-day download window for Message Batch results

Results from the Message Batches API, Claude Platform's asynchronous processor for groups of Messages requests, stay downloadable for 29 days. The clock starts when the batch is created. Once the window closes, the batch itself remains viewable, but its results can no longer be downloaded, so any output worth keeping needs to be fetched within those 29 days.